So that any reachability claim can be checked against the trace supporting it, the evidence is written to disk: findings get records under findings/, and the traces of all remaining items go in inventory.md. The report itself is not a pointer to those files. It arrives as Claude's final message and must stand alone. These outputs come from step 8 of the early reachability audit, stage 2 of the attack-surface-analysis skill in the Claude Security plugin for Claude Code.